Starting fresh on a sign-shop bot that will click through desktop cutting software and check supplier sites, a developer finds several type strings for screen control and can't tell which need a beta header.

The computer use tool on the Claude API has three `type` values:

| `type` | Status | Beta header |
| --- | --- | --- |
| `computer_toolset_20260801` | Stable successor | None |
| `computer_20251124` | Beta | `computer-use-2025-11-24` |
| `computer_20250124` | Beta | `computer-use-2025-01-24` |

The two beta versions are available on the models listed for them. Supported models vary by tool version, so the developer checks that the target model supports the chosen one.

The browser use tool is simpler: `browser_toolset_20260801` is its first version and needs no beta header. It and `computer_toolset_20260801` are client toolsets, whose calls the application runs.